**Which channels still lack Claude Tag settings?**

To answer this for a workspace, begin with Slack, because Slack is where the complete list of channels lives. The beta Claude Tag API, open to Claude Enterprise organizations only, has no entry for a channel until Claude Tag keeps a settings record for it. A channel missing that record is called not set up, and List Slack Channels doesn't return it.